**Checklist: reviewing which Claude artifacts can leave your organization**

Use this as an Owner of a Claude Team or Enterprise organization. Every step takes place in Organization settings > Artifacts.

**1. Check both sharing settings.** Artifacts stay inside when External sharing (sharing with anyone who has the link) and Email invitations outside your organization (inviting specific people by email) are both off.

**2. Know your starting point for invitations.** A Team plan begins with email invitations on, and an Enterprise plan begins with them off. Some organizations can't invite outside people, including those with a hybrid deployment, HIPAA-ready configurations, customer-managed encryption keys (CMEK), zero data retention with redaction, or education or K-12 terms.

**3. Account for individual exceptions.** An artifact that was allowed individually can be shared by link even with both settings off.

**4. Grant a new exception only where needed.** Under Published artifacts, open the artifact's menu, select "Allow external sharing," and select "Allow external sharing" again to confirm. An artifact is listed there only after it has been shared with the organization or with invited people. Its owner can then share it with anyone who has the link, and no other artifact gains External sharing.

**5. Review who has outside access.** Under Published artifacts, look for the Shared outside mark, open that artifact's menu, and select "Manage outside access."

**6. Remove people who no longer need it.** Select the remove button beside the person and confirm with "Remove access" or "Remove invitation." Changing a person's access level is not possible for Owners here.